To see a pane or other interface drawn by a Claude Code mod on your own machine, with the mod's event handlers (hooks) running, use a terminal, the Desktop app, or VS Code. Terminal-only elements won't appear in the Claude Desktop app's Code tab, and WSL and SSH sessions there are excluded. The VS Code extension's chat panel shows drawings within its extension version requirements and limits. Running `claude` in a terminal shows them as well, and an editor's integrated terminal and the JetBrains plugin count as terminals.